One helper function builds chat history for a recruiting agency's assistant, and it strips every reply down to plain text. The developer wonders whether it is safe to use both when a recruiter asks another question and when an unfinished job has to be continued.

With Agent Skills on the Claude Messages API, those cases take different patterns. An ordinary follow-up can carry only the text forward, since the container ID holds the execution state. A response that stopped with `pause_turn`, which marks a paused long-running Skill operation, goes back as-is. In the Python SDK:

```python
# Ordinary follow-up
messages.append({
    "role": "assistant",
    "content": "\n".join(
        block.text for block in response1.content if block.type == "text"
    ),
})

# Resuming after pause_turn
messages.append({"role": "assistant", "content": response.content})
```

So the text-only helper suits follow-ups alone. Either way, the next request puts the earlier container ID in the `id` field of `container`.